"Before version 1.0, minor releases may include breaking changes." Anthropic gave this warning on December 16, 2026 to developers building with Claude in Rust, and it means that moving to a new minor release ahead of 1.0 can break existing code. The warning applies to the Rust SDK for the Claude API, a software development kit that Anthropic announced that day in public beta.